On his first day, a junior accountant clicks a button beside a wallet on the "Reconciliation Gaps" dashboard and wonders whether the gap is now fixed. The dashboard comes from the tres-recon-gaps skill in the TRES Finance plugin for Claude Code, and the click did only one job: it put a prompt on his clipboard.

Two signals confirm it. The button briefly shows "✓ Copied", and a toast, a small notification at the bottom-right of the page, appears with the text "Prompt copied — paste it in the Claude chat to resolve this gap." Both action buttons, "↳ Plug" and "⟳ Auto-fill", respond this way. The gap itself is still open until the accountant pastes the prompt into the Claude chat, where Claude executes the change.